**Our user signed in at the MCP elicitation link from our Bedrock Managed Agents session. That completes the consent, doesn't it?**

Signing in at the link is not enough. After the sign-in, the browser returns to your application, and your application must report that return on a route that AWS defines, using the credentials of whoever is signed in to your application in that browser.

Once that step is done (or in the other cases that `accept` lists), send a `user.mcp_elicitation_response` event with `{"type": "accept"}` as its `response` through the beta Send Events endpoint, signed in as the person who created the session. Amazon Bedrock can also send `accept` after that step, acting as the person. Since a second answer has no effect, your application can always send its own.